**Q: My request to add a project tag value keeps returning 404. I've triple-checked the URL and the `tkey_` ID, so does the endpoint just not exist?**

It exists, but two things besides a typo produce a `404` on the Claude Admin API's Add Project Tag Value endpoint. The first is a missing beta header: every request must include `anthropic-beta: ce-project-tags-2026-10-09`. The SDKs and the `ant` CLI attach it automatically, so it is mainly hand-built HTTP calls that need it added. The second is access. The Admin API for project tags is in beta for eligible Claude Enterprise organizations, and a request from an organization without access to project tags also returns `404`.